**Sort order of List Vaults**

List Vaults (`GET /v1/vaults`) is the beta endpoint of the Claude API that returns vaults one page at a time. The vaults on a page arrive in the response's `data` array, and that array is ordered newest first. A client reading `data` from its first element onward therefore meets the newer vaults before the older ones.